At a client's bakery, Noor photographs the storefront and receives a price list file. The website she is building lives on her home computer, and she usually emails such things to herself to move them over.

With Remote Control, which links the Claude app on her phone to a Claude Code session running on her computer, attachments added in the app reach the local session. Claude sees an attached photo directly as part of her message. Claude Code also saves each photo under `~/.claude/uploads/` and tells Claude the saved file path, so Claude can copy the storefront image into files it creates.

The price list takes a different route. Claude Code downloads files other than photos to her machine and passes them to Claude as `@` file references. Her computer must be on with Claude Code or the Desktop app running.